**The `name` parameter of an Agent Skills activation tool**

The `name` parameter tells a dedicated activation tool, such as `activate_skill`, which Agent Skill to load. It should be constrained to the set of valid skill names, for example by declaring it as an enum in the tool schema. The constraint prevents the model from hallucinating skill names that don't exist. When no skills are available there are no valid names to offer, and the tool should not be registered at all.